Given only a session ID like `sesn_abc123`, you can print the ID and name of each file tied to that Claude Managed Agents (beta) session. In Python:

```python
files = client.beta.files.list(
    scope_id="sesn_abc123",
    betas=["managed-agents-2026-04-01"],
)
for file in files:
    print(file.id, file.filename)
```

The underlying request is `GET /v1/files`, and it must include the `managed-agents-2026-04-01` beta header for session filtering. The parameter doing the filtering is `scope_id`, which Java spells `scopeId`, PHP spells `scopeID`, and both C# and Go spell `ScopeID`.